**What happens at the spend limit on sales-assisted Claude Enterprise?**

*We're invoiced monthly on a sales-assisted Claude Enterprise plan. If we hit a spend limit mid-month, does the extra just roll onto the invoice as overage?*

It doesn't. On a sales-assisted plan, a spend limit prevents usage from continuing past the threshold. Once the limit is reached, usage stops, and it comes back in one of two ways: the next billing period begins, or an owner raises the limit.

If the people affected can't wait for the new period, have an owner increase the limit in Organization settings > Usage. Usage that follows the increase is metered and appears on the monthly invoice like any other consumption.